The agent toolset, type `agent_toolset_20260401`, is configured at two levels when it appears in a Claude Managed Agents agent's `tools` array. Its `default_config` object carries the default permission policy, here `{ type: "auto" }`. Its `configs` array holds one entry per tool, identified by `name`, and `enabled: false` switches that tool off. This TypeScript value disables `web_fetch` and `web_search`:

```ts
const tools = [
  {
    type: "agent_toolset_20260401",
    default_config: { permission_policy: { type: "auto" } },
    configs: [
      { name: "web_fetch", enabled: false },
      { name: "web_search", enabled: false },
    ],
  },
];
```